A duplicate of a key file often carries an altered name, as in `id_rsa copy` or `kubeconfig (1).yaml`. Starting with release 2.1.280, Claude Code keeps such renamed copies on the user's machine, as it does for the key files themselves. The improvement applies to the uploads made by the `/ultrareview` command.